# What the worker does with files, and what it leaves to you

Running Claude Managed Agents (beta, header `managed-agents-2026-04-01`) in a `self_hosted` environment splits file handling between the prebuilt worker, which is the `ant` CLI worker or an SDK worker, and the operator of the host.

The worker handles the inbound side. It downloads each of the agent's skills to `<workdir>/skills/<name>/`. The placeholder `<workdir>` means the working directory, which is the current directory unless the CLI flag `--workdir` or the SDK option `workdir` (Go: `Workdir`) names another. A skill bundle can carry executables for the agent to run directly, and both the CLI worker and the SDK workers preserve the executable permissions recorded in the bundle when they extract it.

Three jobs stay with the operator.

The first is telling the agent where the skills are. `/workspace` is where Anthropic's cloud sandboxes hold skills and repositories, but it is not the self-hosted worker's default. A host that uses `/srv/agent` as its working directory needs an updated system prompt so that Claude can locate the skill files under `/srv/agent/skills/`.

The second applies only when your own code downloads skills instead of a CLI or SDK worker. That code must set the executable permissions itself.

The third is the outbound side. The worker uploads no final deliverables. A finished spreadsheet or report stays where the agent wrote it, typically somewhere under the working directory. On Anthropic's cloud sandboxes the session's system prompt instructs the agent to copy deliverables to `/mnt/session/outputs`. A self-hosted sandbox has no such directory, and its system prompt omits that instruction.